**If my SPIRE token is valid and correctly signed, Anthropic should take it straight away, right? Nothing to register?**

A valid signature alone isn't sufficient. Workload Identity Federation with the Claude API needs two registrations on Anthropic's side before the first exchange:

1. **A federation issuer.** Register your trust domain's OIDC discovery URL, the address served by the SPIRE OIDC Discovery Provider, as a federation issuer.
2. **A federation rule.** Write a rule that matches the workload's SPIFFE ID, the `spiffe://<trust-domain>/<path>` URI that identifies it.

After both exist, the workload presents its JWT-SVID (SPIRE's signed JWT form of that identity) to Anthropic's token-exchange endpoint. Creating issuers and rules requires permission in the Claude Console for your Anthropic organization.